PanOS MCP names objects as one of the areas that it covers on Palo Alto Networks PA-Series firewalls and Panorama. Its Claude marketplace listing on claude.com shows these object tools among the plugin's 117:

```
get_address_objects
get_address_groups
get_service_objects
get_service_groups
```

Two of the names refer to addresses and two refer to services.